How long can a process stay alive for a multi-hour task? Can a run survive an interruption and resume? When an agent works autonomously for an hour and does something surprising, can its steps be reconstructed? Questions like these remain open after a team has an agent harness, the loop and machinery around the model. They belong to six production challenges: hosting and scaling, session management, filesystem management, execution isolation, credentials, and observability. The list comes from Anthropic's Applied AI team, in its explanation of why Anthropic built Claude Managed Agents.